**Four mistakes when restarting a refused turn on another model**

With Resumable Messages (beta on the Claude API, header `resumption-2026-10-08`), a refusal whose `stop_details.resumption.type` is `available_on_other_model` carries a token for a retry on a different model. A client can let that model continue from the turn's complete blocks, or have it begin the turn afresh. These mistakes affect the fresh start, and most also affect a takeover.

**Waiting too long or keeping `fallbacks`.** The retry has to go out within 5 minutes. It sets `resumption.token` to the token, sets `model` to one that a fallback credit retry allows, and leaves `fallbacks` out.

**Assuming server tools won't run again.** When `messages` contains none of the turn's complete blocks, or when no block had completed, the other model starts the turn over, and server tools can run again. The client discards the earlier blocks and sends `container` the way the turn's first request sent it.

**Leaving partial text on screen.** The block that was unfinished at the refusal is never shown to the other model, whether it restarts or takes over. Remove that block from the display.

**Retrying inside the existing message thread.** If the conversation uses a message thread, the retry carries the full conversation, either in a new create request or in a request without `thread`.

A related misunderstanding is that the retry must match the original in everything except the token and model. Besides `resumption`, it can alter the same fields as a fallback credit retry: those that can change, and those that can be removed but not added.